Forklift drivers at a cold-storage warehouse get a text whenever a slotting agent needs a decision. Some get it twice. The developer tried skipping repeats by hashing the request headers, but the hashes never match.

Claude Managed Agents webhooks can deliver the same event more than once, and the `webhook-timestamp` header is re-stamped on every attempt, which changes that hash. What stays constant is the top-level `event.id`, equal to the `webhook-id` header. It identifies the event, not the delivery, so it is the value to dedupe on. In a Flask handler with the Python SDK:

```python
event = client.beta.webhooks.unwrap(
    request.get_data(as_text=True),
    headers=dict(request.headers),
)
if event.id in seen_event_ids:
    return "", 204
seen_event_ids.add(event.id)
```

`unwrap()` verifies the signature and needs the raw request body. The text message is sent only after the ID check passes.